Marek has inherited an add-on that a former colleague wrote for the company's DocSpace installation. Nobody remembers how it works, and the operations team now wants it extended. He needs to understand it, check its quality, and then change it.

In the ONLYOFFICE Developer Tools plugin for Claude, the `apps-plugin-sdk` skill is aimed at this kind of job. Its purpose is to build, audit and explain plugins for ONLYOFFICE Apps (formerly DocSpace) that are made with the Plugins SDK. Provided the inherited add-on was made with that SDK, explaining covers Marek's first need and auditing covers his second.

The skill is meant for use whenever someone wants to create, scaffold, extend or change such a plugin, so it also applies to the extension the operations team requested, or to starting a new plugin later.